**Q: Signature and return fields for TRES Finance's rollup preview query?**

The query is `subTransactionRollupRulePreview`, which the tres-rollup-review skill in the TRES Finance plugin for Claude Code uses to measure a rollup rule's impact. It takes four arguments: `rule` of type `RollupRuleInputType!` (required), `startDate` and `endDate` of type `Date`, and `interval` of type `Interval`. It returns two numbers. `subTransactionCount` is the count of matching sub-transactions, and `transactionCount` is the number of distinct parent transactions they belong to.

```graphql
query RollupPreview($rule: RollupRuleInputType!, $startDate: Date, $endDate: Date, $interval: Interval) {
  subTransactionRollupRulePreview(rule: $rule, startDate: $startDate, endDate: $endDate, interval: $interval) {
    subTransactionCount
    transactionCount
  }
}
```